**Beta headers for mid-conversation changes**

Four beta headers gate the Claude API's cache-preserving mid-conversation changes, which let a request alter its setup without invalidating the prompt cache. `mid-conversation-tool-changes-2026-07-01` and `inline-tools-2026-09-15` each enable `tool_addition` and `tool_removal` blocks. `mid-conversation-system-clear-at-2026-08-21` enables turn-scoped reminders marked `clear_at: "next_user_message"`. `mid-conversation-output-config-2026-07-01` enables the system message that changes effort. The plain `{"role": "system", "content": "..."}` message stands apart because it needs no beta header. Each form also depends on the model supporting it.